**Is SEP-414 a breaking change for my MCP server?**

*I heard MCP adopted a new tracing mechanism in SEP-414 and I'm worried about having to migrate.*

SEP-414 is backward compatible, and it did not introduce a new mechanism. This Model Context Protocol (MCP) proposal, created on 2025-04-25 and now Final, documents conventions that already existed for carrying OpenTelemetry trace context in the `_meta` field. What it adds to the MCP specification is documentation: the value formats for the `traceparent`, `tracestate` and `baggage` keys, a non-normative example, and a note explaining why these keys are exempt from DNS prefixing. Protocol changes made after SEP-414 was finalized are not reflected in it, so look to the current specification and changelog for those.